Archive is a one-way operation on a Claude Managed Agents dream: no unarchive exists. It applies to a dream whose status is `completed`, `failed` or `canceled`, and it sets `archived_at` (Java and PHP `archivedAt`, C# and Go `ArchivedAt`) without altering `status`. The output memory store that the dream produced is not touched, and it is managed separately through the Memory Stores API. Dreams are a research preview on the Claude API for reorganizing agent memory from past session transcripts.